**Watching a live `stream` in `ant`: which flags show events as they come in?**

Pass `--format yaml` and leave off `-r` (`--raw-output`, the flag that prints string results unquoted). With that combination, a live `stream` command in the Anthropic CLI (`ant`) shows its events as they arrive.

Setting the format explicitly also matters on older releases. Before `ant` 2.17.0, a `stream` run at a terminal with no `--format` opens `explore`, the interactive text interface.

Keep this advice to watching a stream yourself. A script that parses a stream should read it with `--format jsonl`, because the `yaml` form of lists and streams changes in `ant` 2.17.0 to one YAML list.